Each month, Gareth reports to his director on how the agency uses Claude. He relies on a screen reader, and the usage graphs gave him nothing to work with, so he asked a sighted coworker to read the numbers aloud while he typed them into his report.

That workaround became unnecessary with release 2026.08.25.2 of Claude for Government, which added text alternatives to the charts on the Admin Console's Analytics page. Screen readers began announcing each chart by name, and they could read the chart's plotted values as a table.

Gareth can open the Analytics page in the Admin Console, move to a chart, and hear its name to confirm that he has the right one. He can then have his screen reader read the values as a table and take the figures for his report from there.